# The error "ANTHROPIC_API_KEY is not set" in a Rust MCP client

This message means the Rust client from the MCP (Model Context Protocol) "Build an MCP client" tutorial (2026-07-28 docs version) tried to call Claude and found no API key in its environment. The lookup happens each time a request is made. When the variable is present, the request goes out as a POST to the `/v1/messages` path under the base URL:

```rust
let api_key = std::env::var("ANTHROPIC_API_KEY").context("ANTHROPIC_API_KEY is not set")?;
// ...
self.http
    .post(format!("{}/v1/messages", base_url.trim_end_matches('/')))
```

Both steps belong to `request_model`, and the fix is to set `ANTHROPIC_API_KEY`.